Consider a chat feature on Claude Platform that passes its quality tests but misses a target for latency or for cost. The developer could keep editing the prompt, though Anthropic notes that prompt engineering is not the best solution for every success criterion. For latency and cost in particular, there is another lever that can sometimes deliver the improvement with less difficulty: choosing a different model.